Mei is a contractor finishing a job for a veterinary clinic chain. The last item on her handover list is retiring a test credential from a vault. She has the URL ready but has left blanks where the version and beta header values belong.

The endpoint she needs, Archive a Credential, is part of the Claude API's beta surface. Its documented example requests fill those two blanks with `anthropic-beta: managed-agents-2026-04-01` and `anthropic-version: 2026-10-21`. Mei copies both exactly:

```bash
curl https://api.anthropic.com/v1/vaults/$VAULT_ID/credentials/$CREDENTIAL_ID/archive \
    -X POST \
    -H 'Content-Length: 0' \
    -H 'anthropic-version: 2026-10-21' \
    -H 'anthropic-beta: managed-agents-2026-04-01' \
    -H "Authorization: Bearer $ANTHROPIC_API_KEY"
```

The same two header values appear in the examples for Claude Platform on AWS and for Google Cloud (Anthropic managed).